**Where do I import `betaZodTool` from, and what does its `run` function get passed?**

Import it from `@anthropic-ai/sdk/helpers/beta/zod`, alongside `z` from `zod`. This beta helper of the Claude TypeScript SDK takes a name, a description, a Zod object as `inputSchema`, and an async `run` function. The tool runner validates Claude's arguments against the schema first, so `run` receives validated input, and whatever it returns is the tool result.

```typescript
import { betaZodTool } from "@anthropic-ai/sdk/helpers/beta/zod";
import { z } from "zod";

const getWeather = betaZodTool({
  name: "get_weather",
  description: "Get current weather for a location",
  inputSchema: z.object({
    location: z.string().describe("City and state, e.g., San Francisco, CA"),
  }),
  run: async ({ location }) => `72°F and sunny in ${location}`,
});
```

Put `getWeather` in the `tools` array of `client.beta.messages.toolRunner`. A JSON-Schema tool made with `betaTool()` differs: it is not validated at runtime, so validate inside its `run`.